Extended output requests, which use the beta header `output-300k-2026-03-24` on the Message Batches API to allow up to 300,000 output tokens, are charged at standard batch pricing. The thing to plan for is time. One response of 300,000 tokens can need over an hour to generate, so a batch of such requests should be planned around the 24-hour window in which batches are processed.